**I've already wired up the first-time Zoom Apps SDK login. I assume re-prompting a user for extra permissions fires its own separate event, so I'll need different handling for it. Is that right?**

No, the event is the same. In the in-client OAuth example from the Zoom plugin in anthropics/knowledge-work-plugins, re-authorization is started with `zoomSdk.promptAuthorize()`, and it fires the same `onAuthorized` listener that the initial authorization fires. You handle it the same way too:

```javascript
await zoomSdk.promptAuthorize();

// Same onAuthorized listener fires
zoomSdk.addEventListener('onAuthorized', async (event) => {
  // Handle same as initial authorization
});
```

For the initial authorization, the example's handler reads `code` and `state` from the event and POSTs them to the app's backend route `/api/auth/token`, which exchanges the code for tokens.